Testers of a PHP tarot-themed storytelling site report that the "live" reading isn't live. A spinner turns for several seconds, and the full text lands at the end. The developer's loop over `$client->messages->createStream(...)` looks correct.

The likely culprit sits below the loop. The Anthropic PHP SDK sends requests through whichever PSR-18 HTTP client it discovers, and streaming works only with a client that returns the response body incrementally. With a buffering client, `foreach` yields every event together once the response completes.

Two remedies exist. Installing Guzzle is the first, since the SDK configures it for streaming automatically when it is the discovered client. The second is handing the SDK a streaming-capable PSR-18 client through the `streamingTransporter` request option:

```php
use Anthropic\RequestOptions;
use GuzzleHttp\Client as GuzzleClient;

$myStreamingClient = new GuzzleClient(['stream' => true]);
$client = new Client(
    requestOptions: RequestOptions::with(streamingTransporter: $myStreamingClient),
);
```